**The on-device configuration copy in Claude Desktop**

The on-device configuration copy is a partial record of the last configuration that Claude Desktop downloaded from the Enterprise Admin Console. Each device keeps one from Claude Desktop 2.7032.0. At the next launch, the app applies the copy before it has finished downloading the current configuration. The copy covers only part of the configuration, and signing out of Claude Desktop deletes it.